Steering a Claude Code session on one's own computer from Claude Mobile or from claude.ai/code takes two capabilities for a Claude Enterprise member governed by custom roles. The first is Claude Code cloud sessions, which has to be on as a precondition. The second, which covers the ability itself, is named Claude Code remote control.